The cold-start-interview skill in the ai-governance-legal plugin of Anthropic's claude-for-legal repository tells Claude how to read the vendor AI agreements that a user shares at setup. For each vendor, Claude maps the data use terms, liability positions, auditability commitments and any AI-specific provisions. It then flags gaps between those terms and what the company said it requires from its vendors.